The `tracestate` header travels further in self-hosted Claude Managed Agents 0.20.0 than it did in 0.18.0. When you export traces, the 0.20.0 server takes a caller's `tracestate` and forwards it together with `traceparent`. An MCP server or model gateway that rejects unknown headers has to allow `tracestate` for this reason. The condition for the forwarding is trace export, so review those services whenever a deployment that exports traces moves to 0.20.0.